"Other tools could write a function," said Chief Innovation Officer Nick Davis. "Claude understood the whole system." He was describing the episode that decided his food bank's choice among several AI tools: Claude Code received a new state's regulations along with the entire FreshTrak codebase and returned a tested, working implementation consistent with the platform's existing design. Anthropic's case study says that, over the preceding six months, Claude became the tool of choice for most of Mid-Ohio Food Collective.